**When the frontend and backend live in separate GitHub repositories**

Suppose a task touches a frontend repository and a backend repository on GitHub. A single session in Claude Managed Agents (beta) can mount both, each cloned into its own directory under `/workspace`. With the Python SDK, you supply two `github_repository` entries in `resources` while creating the session; `agent` and `environment` below were created earlier.

```python
session = client.beta.sessions.create(
    agent=agent.id,
    environment_id=environment.id,
    resources=[
        {
            "type": "github_repository",
            "url": "https://github.com/org/frontend",
            "mount_path": "/workspace/frontend",
            "authorization_token": "ghp_your_github_token",
        },
        {
            "type": "github_repository",
            "url": "https://github.com/org/backend",
            "mount_path": "/workspace/backend",
            "authorization_token": "ghp_your_github_token",
        },
    ],
)
```